Frustrated by a rejected attach, the developer of an aquarium care chatbot is about to make a fresh Google Cloud Storage bucket and start over. The error code should decide the next move. With Enterprise Frontier Safeguards (EFS, in beta), three Admin API values of `error.details.error_code` concern the bucket:

- `storage_not_attachable`: the bucket isn't activated, or `external_storage_id` doesn't name External Storage (Anthropic's record of a bucket) in your organization. Activate it or fix the ID, then resend. For any other reason in the `message`, contact your Anthropic account team.
- `storage_profile_mismatch`: bucket and workspace need the same user profile, or both need none. Follow the `message`.
- `storage_verification_failed`: follow `error.details.failed_checks`.

After that last code, contact the account team before registering another bucket. The same applies before connecting another bucket when a Claude Console save refuses yours.